**I heard there's a size threshold for prompt caching. My request to Claude Haiku 4.5 has lots of small blocks. Does each one have to hit it?**

No, the threshold applies to the total. The minimum length for prompt caching in the Claude API is measured on the sum of all the messages and blocks you're trying to cache, not on individual blocks. For Claude Haiku 4.5, that content must be at least 4,096 tokens long to be cached, so many small blocks can qualify together.

The minimum depends on the model, so don't assume 4,096 tokens holds for other Claude models. A message like "Hi there!" on its own is far too short. Content under the minimum is processed without caching, and no error comes back.